**What does going from a handful of tools to about 500 do to my bill, and does tool search hurt accuracy?**

Anthropic tested this on August 19, 2026, with a 20-issue triage job on Claude Sonnet 5 and prompt caching on, at totals of 7, 17, 52, 102, 252 and 502 tools. Loading every definition raised the run cost from $0.55 at 7 tools to $1.02 at 502. Marking the added definitions `defer_loading`, which places them behind tool search, held it at $0.55 to $0.56 at every size, 45% less at 502 tools.

Every run got 15 to 18 of 20 issues right, with or without tool search. One caveat: no run called a catalog tool or the tool search tool, so this measures the cost of carrying unused definitions.